A freight company's finance lead notices that the bill for its shipment-tracking agent climbs with every turn, because the same long instructions are sent to Claude again and again. She asks the engineer, Tomás, whether repeated text has to cost full price.

It doesn't, because prompts sent to the Claude API can be cached based on set breakpoints. A breakpoint marks a position in the request: the API writes the context up to that point to the cache and checks whether the context matches any prior cache entries. Cached tokens cost less than base input tokens. For that reason Anthropic's April 2, 2026 article on agent harness design recommended designing the harness, the scaffolding that assembles each request for the model, to maximize cache hits. Tomás's task is to set breakpoints and build requests whose repeated context keeps matching what was already cached.